**With two Compose projects up, how can I tell that the new one handled a call? I'm mid-change on a Claude Enterprise MCP tunnel, using the no-gap method.**

Read the new project's proxy log. Either project can take a call at this stage, so a good result in Claude doesn't show which one served it. Make tool calls from Claude and check the log, where `NEW` is the second project's name:

```bash
docker compose -p "${NEW:?}" logs mcp-proxy
```

Keep calling until it shows `request completed` with status `200` or `202`. Proceed to stopping the first project only when that has appeared and no call has failed. After a failed call, run `docker compose -p "${NEW:?}" down` before retrying, and undo or correct the edit immediately.